**"Create the certificate authority and the gateway key", run again for renewal**

This installation step also renews the 825-day egress gateway certificate of self-hosted Claude Managed Agents on Kubernetes. Repeat all of it while no session runs; the deleted `egress-ca.key` isn't needed. Each `kubectl create` line gains a suffix:

```bash
(umask 077 && openssl req -x509 -newkey ec -pkeyopt ec_paramgen_curve:P-384 -pkeyopt ec_param_enc:named_curve -nodes -days 825 \
  -subj "/CN=cma-server egress gateway" \
  -addext "basicConstraints=critical,CA:TRUE,pathlen:0" \
  -addext "keyUsage=critical,keyCertSign,cRLSign" \
  -addext "subjectKeyIdentifier=hash" \
  -keyout egress-ca.key -out egress-ca.crt)
kubectl -n cma create secret tls cma-egress-ca --cert=egress-ca.crt --key=egress-ca.key --dry-run=client -o yaml | kubectl apply -f -
kubectl -n cma-server create configmap cma-egress-ca --from-file=ca.crt=egress-ca.crt --dry-run=client -o yaml | kubectl apply -f -
GATEWAY_KEY=$(openssl rand -hex 32)
printf %s "$GATEWAY_KEY" | kubectl -n cma create secret generic cma-egress-gateway-key --from-file=gateway-key=/dev/stdin --dry-run=client -o yaml | kubectl apply -f -
printf %s "$GATEWAY_KEY" | kubectl -n cma-server create secret generic cma-egress-gateway-key --from-file=gateway-key=/dev/stdin --dry-run=client -o yaml | kubectl apply -f -
unset GATEWAY_KEY
```

Delete the new `egress-ca.key` afterward, because its holder can impersonate any website to your sandboxes.